The Spinach AI plugin for Claude provides three tools, which its Claude marketplace listing names as TestConnection, Search and Fetch. They appear in that order under the listing's "Tools" heading. Spinach AI is the plugin that connects Claude to a user's Spinach AI meeting history, including summaries, key decisions and action items from team syncs.